**Q: The Scopes box on the Claude Tag service-account form says optional. What happens if I skip it?**

The connector falls back to a default. When **Scopes** is empty on a Claude Tag Google connector that uses a GCP service-account key, it requests `https://www.googleapis.com/auth/cloud-platform`.

Fill in the field when you want to name the Google API scopes to request, for example `https://www.googleapis.com/auth/drive.readonly`. For Google Workspace data (Drive, Calendar, Gmail, Docs), your choice has to match the service account's domain-wide delegation entry in the Google Admin console: that entry lists every scope you entered, or the `cloud-platform` scope if you left the field blank.